**Adaptive thinking leaves the amount to Claude**

Adaptive thinking on Claude Platform makes Claude the judge of how much reasoning a request needs before the answer. In the Messages API it is requested with `thinking` set to `{"type": "adaptive"}`, for example on Claude Opus 5.6. Faced with a one-fact question, the model may think only a little or skip thinking altogether. Given a tricky bug, it thinks at length. The determination is made for each request, so the amount of thinking varies from one call to the next.